**Worked example: a first conversation about Wander**

Suppose a person wants Claude to help with their notes in Wander. They open claude.com/marketplace/plugins/wander-md, the Claude marketplace page for a plugin called Wander.md, and choose "Add to Claude." The plugin is offered as a way to search, read, create and edit notes in Wander.

The person then asks about Wander for the first time. According to the marketplace listing, that first question is the occasion for wander-onboarding, the component of the plugin that starts a person on Wander. The listing describes three things it does.

1. It lists the vaults that the connection can see. A vault is the place where the plugin's wander-notes component keeps images and files.
2. It offers a new vault when there is none. If this person's list comes back empty, the offer applies to them.
3. It explains how writes and undo work.

Later requests match the other component's description. If the person asks to find a note, read it, change it, start a new one or organize several, the listing assigns those tasks to wander-notes. Should an edit turn out to be a mistake, wander-notes is described as able to show history and undo changes, and undo is one of the operations that wander-onboarding explained at the start. If the person decides to publish a note or remove one, they say so, since the listing states that wander-notes publishes or deletes a note when asked.